Claude Code mods, TypeScript functions that change how Claude Code works, ship inside plugins, so an organization's existing plugin controls apply to them. Admins can allow or block plugin marketplaces. Where this is configured depends on the plan. On Team and Enterprise plans, an owner sets it in the admin console. On Claude API and third-party API plans, admins push managed settings to users' machines.